A developer adapting a call-list skill for a landscaping firm wants to be sure the firm never phones someone to pitch work that person already bought. The firm's leads are in Zoho CRM, and some of them have since become paying customers.

Anthropic's Small Business plugin handles this in its shared CRM-of-record reference. When a skill pulls a working lead list from Zoho CRM, the reference tells it to pass this parameter:

```
converted=false
```

That value is the default. A converted lead is one that Zoho has turned into a Contact, an Account and a Deal, and it no longer belongs in the open pool. According to the reference, without `converted=false` a closed-won customer reappears as someone to call. The developer's job is to keep the parameter at `false` whenever the goal is a list of leads still to be worked.